A mistyped member name or an extra setting gets a computer use or browser use toolset entry rejected by the Claude Messages API. Per-member adjustments are keyed by member names the toolset actually has, and each value is limited to `defer_loading` and `enabled`. Default behavior needs no entry at all: an absent value, an empty `{}` and a restated default are equivalent. The object that holds these adjustments is `configs`.